A release manager, Priyan, likes that his agent reacts to GitHub pushes, but he wants a rule that stops it from deploying anything on Fridays. So far he has written the rule into the prompt and hoped the model follows it.

SEP-3415, the Model Context Protocol (MCP) Events extension proposal created 2026-10-05, identifies a better place for such a rule. Clients SHOULD support policy evaluation between event receipt and action execution. After the push event arrives and before the resulting action runs, the client application checks the action against its policy.

The protocol does not define how the rule is written. The policy language is an application concern and not a protocol concern, so Priyan expresses his Friday rule in whatever form his client application supports, and there is no MCP message for sending it.